# Review comments: a token-spend report built from Claude API traces

This change computes token spend from OpenTelemetry traces of Messages API requests. A trace is the record of a request, and spans are its steps. The `spans` list and its `tokens` field are our own data structure, filled from the observability platform.

```python
def trace_tokens(spans):
    return sum(s["tokens"] for s in spans if "tokens" in s)
```

**Blocking: the total is inflated.** The Claude API and the Anthropic SDK put a request's token usage on several of that request's spans. This function adds up all of them, so the same tokens enter the sum repeatedly. Please rework it so that each token is counted once.

**Context: one request is many spans.** For a request that creates a message, the API span has children. Each model request gets an `anthropic.model_request` span, and each use of a server tool or an MCP connector tool that the API runs gets a tool span, such as `anthropic.tool_use web_search`. The number of spans is therefore not a request count either.

**Question: why switch content modes?** The description proposes Full content for this report. The content mode decides whether spans include model prompts and responses, which a spend report does not read. Metadata only, the default (`metadata_only` in the SDK), already provides token counts along with identifiers, timing and status. It also includes text that we choose, such as agent and tool names and descriptions and MCP server names. I suggest staying with the default.